**Running a Managed Agents job every week**

A weekly job in the Claude Managed Agents beta, such as a scan each Friday evening, is written as a cron expression paired with a time zone. The expression `0 20 * * 5` with `America/New_York` describes that timing. Both values sit beside `"type": "cron"` in the `schedule` object of a CreateDeployment request.

```json
{
  "name": "Weekly compliance scan",
  "agent": "agent_abc123",
  "environment_id": "env_abc123",
  "schedule": { "type": "cron", "expression": "0 20 * * 5", "timezone": "America/New_York" }
}
```